**Q: I thought Claude does all its thinking up front and then just writes the answer once the tool results come in. Or do I need a beta header to get more reasoning after a tool runs?**

Neither holds for Claude Sonnet 5.5. With adaptive thinking (`thinking={"type": "adaptive"}`), the model may think before its first tool request and again after it reads tool results. This is called interleaved thinking, and it needs no beta header on this model. In a Claude Cookbook Python example, the follow-up response to the weather and news results had two blocks: a new `thinking` block, then a `text` block with the final answer. Thinking isn't guaranteed, because adaptive thinking may skip it on easy requests at lower effort. The example set `output_config={"effort": "xhigh"}` to produce thinking blocks reliably.